**If I add Anthropic's finance plugins to Claude, do I get FactSet and PitchBook data for free?**

Don't count on it. What you get is the connectors, and access to them may require a separate subscription or API key from the provider concerned. Contact your data provider for details.

These are MCP connectors, which link Claude to third-party financial data providers, and they ship in the financial analysis plugin, the core plugin of Anthropic's open-source financial services set. The providers include Daloopa, Morningstar, S&P Global, FactSet, Moody's, MT Newswires, Aiera, LSEG, PitchBook, Chronograph, and Egnyte. Since the add-on plugins, such as equity research and private equity, use these shared connectors, add financial analysis before the others and connect the connectors when asked.